**New to this. An `agent.custom_tool_use` event appeared on my stream in an async tools session. What's the sequence from here?**

In Claude Managed Agents (beta, header `managed-agents-2026-04-01`), that event means the agent is calling one of your custom tools, which your client has to run. If the call is allowed, do three things:

1. Start the tool.
2. Go on reading the event stream while it runs.
3. When the tool finishes, send a `user.custom_tool_result` event.

Step 2 is the easy one to miss. Async tools let the agent keep working during the call, so further events can arrive before your tool is done. A call whose `evaluated_permission` is `ask` is a different case: it needs a `user.tool_confirmation` event from you before the result.